**Q: Does my customer-managed key encrypt every Claude file and chat itself? I pictured each one being encrypted with my key, one by one.**

No, your key sits one layer higher. With Anthropic's customer-managed encryption keys (CMEK), the stored data is encrypted and decrypted by data keys that Anthropic uses. Your key's job is to encrypt those data keys, a step called wrapping. This two-layer design is known as envelope encryption: data keys lock the data, and your key locks the data keys. Whenever Anthropic writes or reads your stored data, it asks your key management service (KMS) to wrap or unwrap a data key, so your key is still involved even though it never touches the data directly.